**Orchestrator pattern in Claude Managed Agents (Claude Cookbook, July 2026)**

"Orchestrator pattern: big models for planning, small models for execution" is a Claude Cookbook recipe by Brad Abrams built on the Claude Managed Agents multiagent config. A frontier orchestrator plans and synthesizes, while cheap search workers do the token-heavy web reading in parallel threads. Cost is metered and attributed with per-thread `usage.list_cost`, and a session budget acts as the guardrail on fan-out. The recipe compares the team against a rigor-matched solo-frontier control, with real bills.